**Q: I set `CLAUDE_CONFIG_DIR` in one of my shells, and `claude agents` there doesn't list the background sessions I started earlier without it. Is that a bug?**

No, that follows from where Claude Code keeps background session state. The state lives under your Claude Code config directory, which is `~/.claude` by default. When `CLAUDE_CONFIG_DIR` is set, the supervisor (the background service that runs your background sessions) uses that directory instead of `~/.claude`. It also runs as a separate instance with its own sessions.

So you have two supervisor instances: one for `~/.claude`, holding the sessions you started earlier, and one for your custom directory. To see the earlier sessions in agent view, which is in research preview, run `claude agents` from a shell where the variable isn't set.